A growth marketer wants to get from nothing to a first on-brand sales email and needs the steps in order. The quick start for Tribe AI's Brand Voice plugin has five:

1. Install the plugin and open Claude Cowork.
2. Connect at least one platform. Notion is recommended because it federates across Google Drive, SharePoint, Slack and Jira.
3. Run `/brand-voice:discover-brand`, and Claude searches the connected knowledge bases for brand materials automatically.
4. Run `/brand-voice:generate-guidelines` to produce a durable set of guidelines from the discovery report.
5. Use `/brand-voice:enforce-voice` when creating sales emails, proposals, LinkedIn posts or anything customer-facing.

If he already knows which files matter, he can point Claude at specific documents instead. The README says the plugin walks the user through the process either way.